Handing a task to the wrong colleague costs a small team a day. At a fitness company whose workout-plan app uses Claude, the product lead must pick one of three engineers to do the Azure work that lets Anthropic use a company-held key, and each engineer has different Azure rights.

The work is the Azure half of setting up customer-managed encryption keys (CMEK) with Azure Key Vault, and it calls for permissions in two places.

On the vault, the engineer must be able to create keys and to assign RBAC roles (Azure's role-based access control), since Anthropic gets access to the key through a role assignment.

In the Entra tenant, the engineer must be able to create service principals, because Anthropic's application is added as one. Application Administrator, Cloud Application Administrator, or an equivalent custom role provides this.

Rights on the vault alone do not cover the whole job.